**Which hosts to allow before an agent uses an MCP server**

One host or two? The count depends on how the agent authenticates. On a self-hosted Claude Managed Agents server, connecting an MCP server always starts with allowing that MCP server's host. Where OAuth credentials are involved, the host of the token endpoint has to be allowed in addition. The setting that receives these hosts is the allowlist for MCP servers.